"How do I..." questions about KoalaFix can be answered from the product's own documentation through the connector itself. KoalaFix, a shared team memory listed in the Claude marketplace, includes two tools for this purpose. Searching the help pages is the job of `docs_search`, and reading them is the job of `docs_read`.